**The manual work behind choosing a vendor**

Done by hand, a vendor comparison means opening one PDF after another and reconciling prices that are built differently, such as a flat rate against a per-employee charge. It also means noting which features cost extra and spotting contract clauses buried in small print. Uploading the proposals to Claude saves this effort. Claude goes through all the documents, identifies how each vendor prices its service, highlights the meaningful differences, and flags terms that need attention.